`outcome_evaluations` is an array in the Claude Managed Agents session object that holds per-outcome evaluation state, with entries of type `BetaManagedAgentsOutcomeEvaluationResource`. Amazon Bedrock does not support outcomes. For a session on Amazon Bedrock, such as one returned by the beta endpoint `POST /anthropic/v1/sessions`, the list is therefore empty unless the session already holds an evaluation.